**Top-level auto caching (Claude API)**

Top-level auto caching is the simplest way to start prompt caching, the reuse of an already-processed prompt prefix, on the Claude API. It is enabled by passing `cache_control={"type": "ephemeral"}` on the request. The API places a single breakpoint, the marker that ends the cached prefix, after the last cacheable block and slides it forward as the conversation grows. It pays off only if the prefix is actually stable. With Anthropic's Python SDK:

```python
r = client.messages.create(
    model=MODEL,
    max_tokens=512,
    system=SYSTEM_PROMPT,
    tools=TOOLS,
    messages=messages,
    cache_control={"type": "ephemeral"},
)
```